`/effort` sets the effort level in Claude Code and runs as soon as you send it, without being queued, even while Claude is working. The new level applies to the next message you send. To have it start in the turn Claude is already working on, queue a message while Claude is running tool calls, by typing it and pressing `Enter`. Claude Code passes such a message to Claude once those tool calls finish, within the same turn.